Claude Desktop's `deploymentMode` key (version 4.16336.0 or later), when set to `3p` or `1p` in a managed source such as an MDM profile, does more than pin the device to third-party inference or to standard mode. A user can't move the device to an Enterprise Admin Console organization, and the app neither offers nor accepts the Claude API account sign-in. An administrator who wants to allow the move, but only to their own organization, sets `forceLoginOrgUUID` instead.